A platform administrator, Noor, supports developers who use Claude Code through Amazon Bedrock. One of them reported that passing `--system-prompt-snapshot on` changed nothing on his machine, and Noor suspected a typo until she looked at the installed version.

That flag controls whether Claude Code reuses the system prompt recorded on a conversation's first request (`on`) or rebuilds it for every request (`off`). Before v2.1.268, sessions that don't fetch feature flags rebuilt the prompt on every request, and the flag had no effect in them. Those sessions included ones on Amazon Bedrock, Google Cloud's Agent Platform, and Microsoft Foundry.

Noor can confirm the version and move the developer to the latest release:

```bash
claude -v
claude update
```

A number below 2.1.268 explains the report. The same check applies to colleagues working through Google Cloud's Agent Platform or Microsoft Foundry.